**Copied a profile ID from a different organization; now 400**

*We pasted a user profile ID created under another of our Claude organizations into a test call. The header is there, yet the Claude API says `invalid_request_error`.*

The ID has to belong to the organization making the request. Under Claude Platform linked billing, currently in beta, the Claude API returns `400 invalid_request_error` with no error code when `anthropic-user-profile-id` contains an ID that is malformed or isn't one of your organization's user profiles. Replace the value with the customer's user profile ID from your organization, and check it for copy errors.

A missing header is a separate case. Setting `bill_to: "user_profile"` with no header at all returns 400 `user_profile_required`, unless the request uses the customer's access token.